**What's on the Key Operating Metrics Dashboard in the initiating-coverage report template?**

It is Chart 7 in the Financial Analysis & Performance section of the initiating-coverage skill's report template, in Anthropic's anthropics/financial-services repository, and it is a multi-panel chart showing 3-4 key metrics. The template lists four candidates, each with alternatives. One is customer count or user growth. Another is ARPU (Average Revenue Per User) or ACV (Annual Contract Value). A third is customer cohort retention or net revenue retention. The last is a unit economic metric, such as LTV/CAC (customer lifetime value relative to customer acquisition cost) or magic number.